The cache-read price of Claude Sonnet 5.5 on Claude Platform has been halved since launch. A cache read happens when prompt caching serves previously sent prompt tokens, and for this model it is now charged at $0.10 USD per million tokens, down from $0.20 USD. Cache-read prices vary between models, so this rate should not be applied to any other Claude model.